**Why two trust statements per role in the EFS template? The second looks like a duplicate.**

They allow different actions. In the Enterprise Frontier Safeguards (EFS) CloudFormation template for a customer-held S3 bucket, the first trust statement covers `sts:AssumeRole`. The second, `AnthropicRolesNameTheirPurpose`, covers `sts:SetSourceIdentity`. The ingest, read, maintenance, media-erasure and verify roles each have it. It applies to `anthropic-storage-broker-*` roles in AWS account `804820989669` inside Anthropic's AWS organization, and only for the source identity values that the role lists. This is the ingest role's version, where `o-xxxxxxxxxx` is a placeholder for Anthropic's organization ID:

```yaml
- Sid: AnthropicRolesNameTheirPurpose
  Effect: Allow
  Principal: {"AWS": "arn:aws:iam::804820989669:root"}
  Action: sts:SetSourceIdentity
  Condition:
    StringEquals:
      aws:PrincipalOrgID: o-xxxxxxxxxx
      sts:SourceIdentity: [anthropic-efs-ingest]
    ArnLike: {"aws:PrincipalArn": "arn:aws:iam::804820989669:role/anthropic-storage-broker-*"}
```

Unlike the assume-role statement, this one has no `sts:ExternalId` condition.